Matching Claude Code activity to named people is simplest for those who signed in with OAuth, which is the most frequent case. Their records in the Claude Code Analytics API carry an email address that can serve as the lookup value. In Python, with `record` as one item from the response's `data` array:

```python
if record["actor"]["type"] == "user_actor":
    email = record["actor"]["email_address"]
```

The type to check for is `user_actor`; usage authenticated by API key arrives under a different type, `api_actor`.